Aisha disliked the proposal Claude had just presented in her terminal and wanted out, so she pressed the shortcut she always uses to switch modes. Claude took that as a yes and began the work.

In Claude Code's plan mode, where Claude proposes changes before making them, `Shift+Tab` does two different things depending on what is on screen. With no approval prompt open, it leaves plan mode. At the prompt asking whether to approve the plan, the same keys approve it.

To exit from the approval prompt without accepting the plan, she needs two steps:

1. Press `Esc` first.
2. Press `Shift+Tab` to leave plan mode.

If she only wants a different proposal, the prompt's **No, keep planning** option keeps her in plan mode so she can tell Claude what to change.